`Next()`, `Current()`, `Err()` and `Close()` are the four methods that drive a stream from `client.Messages.NewStreaming` in the Claude API Go SDK. `Next()` is the loop condition, and `Current()` supplies the event for that iteration. `Err()` is checked for failure after the loop, while `Close()` is deferred as soon as the stream exists.

```go
stream := client.Messages.NewStreaming(ctx, params)
defer stream.Close()
for stream.Next() {
    event := stream.Current()
    _ = event // handle the event here
}
if err := stream.Err(); err != nil {
    log.Fatal(err)
}
```